Defense counsel for a distributor believes the case could end without a trial and asks which points are clean enough to put before the judge, and which ones the plaintiff can keep alive.

The `/claim-chart` skill in Anthropic's claude-for-legal repository, within the Litigation Counsel plugin, frames its civil element chart for exactly this when the phase is a motion for summary judgment (MSJ). For each element it asks whether there is a genuine dispute of material fact. The chart's cell states carry the answer. A `supported` cell for the movant, the party bringing the motion, with no contradicting evidence is what the skill calls "summary-judgment ammunition." A `disputed` cell is "MSJ-defeating." Counsel reads the State and Evidence contradicting columns together, because `supported` counts as ammunition only where nothing is cited against it.